**Keeping or closing a personal Claude account when joining a team**

Having a personal Claude account under an email address doesn't normally force a person to give it up on entering a Team or Enterprise organization with that same address. The personal account can stay alongside the organization one, unless the organization has claimed it. Closing the personal account is the other choice. These options apply to people who join through the organization's invite link.